**What will I be asked first, and what do I get at the end, if I run the claude-api skill's cost workflow?**

You invoke it like this:

```
/claude-api cost-optimize
```

The workflow runs ordered steps. Step 0 establishes three things: the scope of the review, the quality bar, and the baseline. From there it makes a holistic pass over how your project uses the Claude API, covering request shape, caching, loop structure, output, batching, effort and model. Presenting the profile, the ranked plan and the findings is part of the run. Step 4 closes the workflow with two deliverables, the cost profile and the changes.